Rockhopper is a product listed in the Claude marketplace on claude.com. Its listing describes it as "the audit trail and governance layer for every file your team and your AI touch." The entry carries an "Add to Claude" link and explains Rockhopper MCP, the connection that gives an AI assistant access to the version, change history and approval status of a team's governed spreadsheets, presentations and documents.